**Q: I have a region in my environment variables and a different one in my AWS profile. Which does the Anthropic Python SDK's Bedrock client use on v1?**

The environment variable wins over the profile. In version 1 of the Anthropic Python SDK, `AnthropicBedrock` and `AsyncAnthropicBedrock` resolve the AWS region in this order:

1. The `aws_region=` argument.
2. The `AWS_REGION` / `AWS_DEFAULT_REGION` environment variables.
3. The configuration of the boto3 session for the given `aws_profile`.

The third step changed in v1: earlier versions ignored the profile argument for region lookup. To override both of your settings, pass the region directly, as in `AnthropicBedrock(aws_region="us-east-1")`. When none of the three supplies a region, constructing the client raises a `ValueError`.